Priya works in regulatory affairs at a small drug company that plans to file in several countries. She uses Claude and wants to know whether a plugin covers drug regulation worldwide, and who stands behind it.

The Claude marketplace lists a plugin called Cortellis. It is the Cortellis Regulatory Intelligence MCP server, made by Clarivate, and it provides global drug regulatory data and intelligence. MCP stands for Model Context Protocol, and an MCP server is a program that connects an AI application to outside data.

Cortellis fits her question because its subject is drug regulation and its scope is global. Her second question has two answers: Clarivate is the maker, and the listing is marked "Anthropic verified".

To look at it, Priya opens https://claude.com/marketplace/plugins/cortellis. The listing also carries a "View source" link for the plugin source.